A new key is the usual cure for a 403 from the Claude Compliance API, but it is worth checking the cause first when the failed call was a project or file delete. If the project is in the new projects experience, the refusal may have nothing to do with scope. Look for an error code in the response, since this refusal usually includes one. The case goes by the name Delete refused by organization settings.